The Clio plugin for Claude, which brings Clio's legal AI agent Vincent into Claude, has one stated prerequisite: the user needs Clio Work. Meeting that requirement does not give everyone the same capabilities, because the features that are available and the jurisdictions that are covered both depend on the user's plan.